**Editing the bucket name in your stack cuts off the old bucket**

It can look efficient to change your current stack so it targets a different Amazon S3 bucket, but in Enterprise Frontier Safeguards (beta) that edit makes Anthropic lose access to the previous bucket while your data is still inside it. Both buckets need working access during a move. Build the replacement through a fresh CloudFormation stack or, if you use Terraform, in a new folder.